**What pod spec does the self-hosted Agent Proxy need for secret references?**

*The ConfigMap and Secret exist in our cluster. How do I wire them into the proxy's pod?*

Add these settings under your container's name, then roll out the changed pod spec:

```yaml
spec:
  securityContext:
    fsGroup: <proxy-group-id>
  containers:
    - name: agent-proxy
      env:
        - name: SELF_HOSTED_AGENT_PROXY_SECRETS_FILE
          value: /etc/agent-proxy-config/secrets.yaml
      volumeMounts:
        - name: secrets-file
          mountPath: /etc/agent-proxy-config
          readOnly: true
        - name: secret-values
          mountPath: /etc/agent-proxy-secrets
          readOnly: true
  volumes:
    - name: secrets-file
      configMap:
        name: agent-proxy-secrets-file
    - name: secret-values
      projected:
        defaultMode: 0440
        sources:
          - secret:
              name: example-api-token
```

The ConfigMap holds the proxy's secrets file, and the projected volume holds the credential values. Both are mounted read-only. Each further Secret gets another item under `sources`. If the pod already sets `fsGroup`, keep it. Otherwise, use a group that only the proxy's user is in. After the rollout, check that `/readyz` answers 200.